**Any downside to minting a new root CA each time I issue a server certificate for an MCP tunnel deployment?**

Yes. A Claude Enterprise MCP tunnel has just two places for certificate authorities (CAs), and every new CA you add occupies one. So under the "Your own server certificate" option, if you created a CA for this option earlier and it's still active on the tunnel, keep using it. Take its `ca.crt` and skip two steps: creating the CA and adding it to the tunnel with an Owner. You still issue `tls.crt` and `tls.key` directly from that CA, run the server certificate check, and load the pair into the `tunnel-tls` Secret for the proxy.